Two checks come before running a Claude API agent's tool calls at the same time. First, confirm that nothing in the application prevents the model from issuing multiple calls per response. Second, identify tools that change state or depend on ordering, since these may still have to execute one after another. With both settled, the remaining independent calls can benefit from parallel tool use.